Request-level detail about Claude Cowork can flow into the observability tools that a Claude Enterprise organization already has. The streamed events show which model handled a request, its token counts, how long it took, and a cost figure that is an estimate. The route for streaming these Cowork events is OpenTelemetry.